**Do my `Monitor` allow rules apply in Claude Code's auto mode?**

*I have allow rules for `Monitor`, yet in auto mode those commands still seem to get reviewed. Is my config broken?*

Your rules are probably fine; auto mode deliberately ignores them while it is on. Claude Code 2.1.236 (August 19, 2026) listed this as an improvement to auto mode: `Monitor` allow rules are set aside for as long as auto mode is active. The result is that Monitor commands go through the same review that Bash commands get in auto mode, instead of being waved through by an allow rule. The setting-aside is tied to auto mode being active.